**A live SQL panel that fills as the model types**

*My app defines its own `run_query` tool on the Claude API, and the SQL can run to hundreds of lines. The editor panel stays empty until the call is complete. Can it fill in live?*

It can, with eager input streaming, also known as fine-grained tool streaming. It applies to user-defined tools like yours and lets the application display a long tool input while Claude is still writing it.

Two cautions come with it. The input may reach you as invalid JSON, so deal with that case before you execute `run_query`. Also restrict early behavior to things you can undo: painting partial SQL into a panel is reversible, while running a half-written statement that changes data may not be.